The Analytics dashboard is the place in a Claude Enterprise account where the organization's usage and spend are displayed. Among its figures are total spend and spend by model, shown for the month, the quarter, or the year. These numbers help answer how much the organization is spending on Claude today and which models that spend sits in.